The forecast spreadsheet at a hotel-review summarizer has a cell labeled "share of requests that reuse the stored instructions," and someone typed 100%. The product sends thousands of reviews to Claude each night in bulk, all behind the same long instruction text.

That cell describes the prompt cache hit rate in the Message Batches API, and 100% is the wrong assumption. Users of prompt caching in batches typically see hit rates from 30 percent to 98 percent, depending on their traffic patterns. Hits are not guaranteed: batch requests are processed asynchronously and concurrently, so the cache serves them on a best-effort basis.

A low case and a high case across that range make a more realistic forecast. To raise the likelihood of hits, the team can put identical `cache_control` blocks in every request, keep requests flowing steadily, and share as much cached content as possible.